**Q: I seem to remember the retiring QuickBooks connector for Claude having tools for importing transactions and handling company details. Am I right?**

You are. Among the tools listed for "[Retiring] Intuit QuickBooks" are two with import in the name, `quickbooks-transaction-import` and `quickbooks-import-status`. Two more names refer to company or profile information: `company-info` and `quickbooks-profile-info-update`. Three of the four begin with `quickbooks-`, while `company-info` has no prefix. The marketplace listing supplies the names without parameters or further detail. The connector itself will be removed from the directory on Dec 22, 2026, and will stop working in January 2027.